A first trial of customer-paid Claude usage depends on who clicks approve. While the developer's OAuth app is not yet live, linking is limited to the app's test users, so the test customer's approver must be added as one beforehand. Linking and billing that customer comes next, with testing and publishing the app as the final stage. This sequence applies to Linked billing integrations built on Claude Platform OAuth, which is in beta.